`prompt=f"{HUMAN_PROMPT} Why is the sky blue?{AI_PROMPT}"` is a single-turn Text Completions prompt from the `anthropic` Python SDK 0.x: one question wrapped in two marker constants. In 1.x the question becomes the `content` of one `user` message passed to `client.messages.create()`. The import line `from anthropic import AI_PROMPT, HUMAN_PROMPT` is deleted, because both constants are removed in 1.x.

```python
# 0.x argument to client.completions.create()
prompt=f"{HUMAN_PROMPT} Why is the sky blue?{AI_PROMPT}"

# 1.x argument to client.messages.create()
messages=[{"role": "user", "content": "Why is the sky blue?"}]
```